**Four mistaken beliefs about operator-only authentication**

Operator-only authentication is a behavior of Linked billing in Claude Platform OAuth, a Beta Service. It determines whether an app's operator service account can bill a linked customer by itself.

**"Billing a customer always requires their access token."** By default it doesn't. The service account can bill any linked customer by naming that customer's user profile and setting `bill_to: "user_profile"` in `billing_policy`. This continues to work after the customer's access token has expired.

**"Disabling it makes the service account useless."** The account keeps two jobs: managing user profiles and sending the requests that you pay for. What it loses is tokenless billing. A request from the service account alone that sets `bill_to: "user_profile"` for a linked customer is refused with `403 user_profile_not_billable`.

**"The customer's status will show that something broke."** The customer continues to appear as **Linked** while those requests are refused. Watch your logs for `user_profile_not_billable` to find code that still bills through the service account alone.

**"The change is permanent."** It is one reversible setting. In the Claude Console it appears on the app's **Client authentication** tab, under the operator service account, as **Disable operator-only tokenless authentication**. You turn it on and confirm in a dialog box, and you turn the same setting off to return to the default. The API calls it `disable_operator_only_auth`. Because the name begins with "disable", turning the setting on is what turns operator-only authentication off.